A QA tester files a bug against her team's Model Context Protocol (MCP) server: a call to the tool `foo` is refused as a mismatch, though the names look identical. The raw capture shows stray spaces around the name in the header.

Her report is valid. SEP-2243 (created 2026-02-04, Final) has Streamable HTTP clients copy `params.name` into the `Mcp-Name` header, and servers reject requests whose header and body disagree. Extra whitespace around a standard header value does not count as disagreement. Given the header `Mcp-Name:  foo ` and this body field:

```
"params": {"name": "foo"}
```

the server MUST accept the request, trimming whitespace per the HTTP spec. The fix is to trim the header value before comparing it with the body. SEP-2243 describes the design as it was accepted, and the current MCP specification carries the authoritative requirements.